**Surely anything in Claude's Admin API accepts a Console Admin API key? I planned to use one in our secrets-rotation pipeline for telemetry destinations.**

Changes to OpenTelemetry destinations are an exception. The Claude API always refuses a Console Admin API key for them, and by default it refuses other API keys as well. Two credentials work: an admin sign-in to the `ant` CLI, or an `org:admin` token for a service account that has the admin role. Your rotation pipeline should send the token. If it sends a key that gets refused, the destination's headers keep the old credentials, and span deliveries start failing once your observability platform revokes them.